`has_more` and `next_page` drive pagination on the Claude API's List Compliance Group Members endpoint (`GET /v1/compliance/groups/{group_id}/members`). `has_more` is a boolean stating whether more records exist beyond the current result set. `next_page` is the token for the following page, and it can be null. To continue, a client checks `has_more` and passes the `next_page` token as the `page` query parameter in its next request, treating it as an opaque string.